**Planning a second bucket or a large workspace rollout**

Before adding a second Google Cloud Storage bucket, or rolling one bucket out to many workspaces, talk to your Anthropic account team. Do this ahead of the Claude Console selection or the Admin API attach. The reason is that Anthropic restricts the number of each, and going over a limit means that data doesn't arrive in the bucket while the Console reports nothing wrong. These limits belong to customer-owned storage in Enterprise Frontier Safeguards (EFS), a Claude Platform beta.